Seeing `session.status_idled` ahead of `session.outcome_evaluation_ended` doesn't prove that the session idled before the outcome was produced. Claude Managed Agents (beta) webhooks have no ordering guarantee, which also lets `.deleted` overtake `.archived` for one resource. Let the resource you fetch determine your state. Repeats happen too, and a repeat can be thrown away. You spot one by an identifier that is assigned per event and stays the same on each delivery attempt: the top-level `event.id`.